An agent's turn ending and its session turning idle can mean, in Claude Managed Agents, that the request was declined by a safety classifier. To tell, an app examines the idle event and checks both `stop_reason` and `stop_details`, since a match in just one is sufficient. A type of `refusal` in either field identifies the turn as a refusal.